**Which org-management calls can't be made with an API key at all?**

*Before I build our Anthropic admin tooling around one Admin API key, are there endpoints that key will never reach? I'd rather find out now than in production.*

Yes. Among the Admin API's organization resources, three are OAuth-only: service accounts (`/v1/organizations/service_accounts`), federation issuers (`/v1/organizations/federation_issuers`) and federation rules (`/v1/organizations/federation_rules`). They reject API keys, and that includes an `sk-ant-admin...` key. Each call to them needs an OAuth token with the `org:admin` scope, sent as `authorization: Bearer`.

The SDKs and the `ant` CLI read that token from `ANTHROPIC_AUTH_TOKEN`. If `ANTHROPIC_API_KEY` is also set, they use the API key, so clear it for these calls. Requests that create, change or delete a telemetry destination also require the `org:admin` token.